**Where are the printed output, the exit code and the files in a code execution result?**

*I'm fairly new to this. After Claude runs code through the beta Messages API, which fields hold what it printed, and how are files represented?*

Look at the `code_execution_result` object, one of the forms that the `content` of a `code_execution_tool_result` block can take in the beta Messages API. It has `stdout` and `stderr` as strings and `return_code` as a number. It also has its own `content` array, in which every entry has `type: "code_execution_output"` and a `file_id` string. All four fields are required on the object.

```json
{
  "type": "code_execution_result",
  "stdout": "42\n",
  "stderr": "",
  "return_code": 0,
  "content": [
    {"type": "code_execution_output", "file_id": "YOUR_FILE_ID"}
  ]
}
```